**Can I construct a Claude thinking block myself?**

*I'm new to the Claude API. I saved just the thinking text from a response and built a fresh block from it for the next request. I assumed that the text was enough, but I got:*

```text
messages.{i}.content.{j}.thinking.signature: Field required
```

The text alone isn't enough. A thinking block carries Claude's reasoning along with a `signature`, and your rebuilt version left the signature out, so the API answered with a 400 `invalid_request_error`.

You can't author one of these blocks by hand. The fix is to hold on to the block that came in the response and send that block back, signature included, instead of recreating it from pieces.